**Q: Is `/v1/user_profiles` one of the Claude Admin API endpoints? Trying to work out which secret our customer-registration service should load.**

No, it's a separate API. The Admin API lives under `/v1/organizations/*` and manages the organization itself, while `/v1/user_profiles` registers end customers for request attribution. On the Claude API, the user profile endpoints accept either a Developer API key or a token carrying the `workspace:developer` scope. An Admin API key (`sk-ant-admin...`) is the wrong credential for them. Check the identity behind the secret as well: whether it's a person or a service account, it must hold the developer role or a higher one. Your registration service therefore needs a developer-level credential and has no use for the admin key on these calls.